Because `rendering/docx.md` fully specifies how the Word renderer behaves, reading the code in `scripts/` would reveal nothing new, according to the `k12-lesson-plan-creation` skill in anthropics/k12-teacher-skills. The skill therefore bars Claude from opening those scripts or running cat, head or grep on them. Revising a Word lesson document follows one route: the change is made in `lesson.json` and the documents are rendered again. Hand-editing the output and writing layout code are both ruled out.